**API tracing spans and refusal debugging**

API tracing on Claude Platform gives each request a span, and two items in that span matter when a request is declined: the refusal category and the model that served the request. The serving model is useful where fallback is in play, since the response may come from a model other than the first one tried. Reading traces is one of three debugging steps for refusals, beside logging the category and contacting support.